A support engineer named Tomás gets a message from a teammate: "I asked for a bigger budget last week. Can you check on it?" Tomás already has the ID of that request and has no need to scan everyone else's. The Get Spend Limit Increase Request endpoint in the Claude API's beta organization endpoints retrieves a single spend limit increase request:

```
GET /v1/organizations/spend_limit_increase_requests/{spend_limit_increase_request_id}
```

He replaces `{spend_limit_increase_request_id}` with the request's ID and sends a `GET`. This call retrieves the request, whereas approving or denying a pending one takes a separate `POST` to the same path with `/approve` or `/deny` added.